**Q: Registering our own Entra app for Claude for M365 on Bedrock. We only use Excel and Word, mostly in the browser. Do I skip the Graph permissions?**

Skip only the mail and calendar ones, which are for Claude for Outlook. Every Office app, including Excel, PowerPoint, and Word, still needs the Microsoft Graph permission `User.Read` with admin consent on the application you register.

Browser use adds one more setting. For Excel, PowerPoint, and Word on the web, add this single-page application redirect URI to the registration:

```text
https://pivot.claude.ai/msal-redirect.html
```

If you deploy Claude for Outlook through the same application, it needs the mail and calendar permissions (`Mail.ReadWrite` and `Calendars.Read`), along with `User.Read` and `offline_access`, granted with admin consent.